**Can I rely on one ID per project when I join Usage and Cost Analytics API rows to my own project table?**

Not for upgraded projects. In reports by project and project tag (beta, header `analytics-usage-cost-2026-08-24`), a project that was upgraded can be listed under two IDs: one that starts with `claude_proj_` and one that starts with `chan_`. Seeing both is expected, so let your join handle two IDs for one project.

The prefix also determines the name lookup. For a `chan_` ID, call Get Project Usage rather than Get Chat Project Usage. For a `claude_proj_` ID, Get Chat Project Usage can return the name, but it omits projects with no chat activity in the requested range.